Freelance translator Youssef wants to generate his own invoices from code. He has no template file, so he needs a blank A4 sheet with a regular and a bold typeface ready to use.

The setup comes from the pdf skill reference of the research agent in Anthropic's claude-agent-sdk-demos repository, which creates a PDF from scratch with the JavaScript library pdf-lib:

```javascript
import { PDFDocument, rgb, StandardFonts } from 'pdf-lib';

async function createPDF() {
    const pdfDoc = await PDFDocument.create();

    const helveticaFont = await pdfDoc.embedFont(StandardFonts.Helvetica);
    const helveticaBold = await pdfDoc.embedFont(StandardFonts.HelveticaBold);

    const page = pdfDoc.addPage([595, 842]); // A4 size
    const { width, height } = page.getSize();
}
```

`PDFDocument.create()` starts an empty document. Each `embedFont` call adds a font, here `StandardFonts.Helvetica` and `StandardFonts.HelveticaBold`. Passing `[595, 842]` to `addPage` gives the A4 page, and `page.getSize()` returns the width and height that Youssef uses to position content. The imported `rgb` supplies colors for later drawing.